# Video events in the Zoom Meeting SDK: IMeetingVideoCtrlEvent

An application built on the Zoom Meeting SDK learns about video changes by implementing `IMeetingVideoCtrlEvent`. In the Zoom plugin's advanced video guide for Windows, kept in anthropics/knowledge-work-plugins, a sample class named `CameraControlManager` shows the pattern. It implements the interface, obtains the controller through `meetingService->GetMeetingVideoController()`, and passes itself to the controller with `SetEvent(this)`.

One group of callbacks concerns video order, meaning the arrangement of participants in gallery view. `onHostVideoOrderUpdated(IList<unsigned int>* orderList)` reports a change made by the host. `onLocalVideoOrderUpdated(IList<unsigned int>* localOrderList)` reports a change to the user's personal arrangement. `onFollowHostVideoOrderChanged(bool bFollow)` reports which of the two is in use: true for the host's order, false for the local one.

A second group concerns camera control. Requests from other people to steer the local camera are delivered to `onCameraControlRequestReceived`, along with a handler object. The sample accepts every such request without prompting:

```cpp
void onCameraControlRequestReceived(unsigned int userId,
                                    CameraControlRequestType requestType,
                                    ICameraControlRequestHandler* pHandler) override {
    // Auto-approve camera control requests
    if (requestType == CameraControlRequestType_RequestControl) {
        pHandler->Approve();
    }
}
```

The remaining callbacks are described as required, and the sample satisfies them with empty bodies:

```cpp
void onUserVideoStatusChange(unsigned int userId, VideoStatus status) override {}
void onSpotlightedUserListChangeNotification(IList<unsigned int>* lst) override {}
void onHostRequestStartVideo(IRequestStartVideoHandler* handler) override {}
void onActiveSpeakerVideoUserChanged(unsigned int userid) override {}
void onActiveVideoUserChanged(unsigned int userid) override {}
void onUserVideoQualityChanged(VideoConnectionQuality quality, unsigned int userid) override {}
void onVideoAlphaChannelStatusChanged(bool isAlphaModeOn) override {}
```